Marta is wiring a help-desk interface to an agent and needs buttons for Send, Stop and Approve. She also wants to show a "pending" label on messages that have not been handled yet.

Claude Managed Agents communicates through events named `{domain}.{action}`. Every event has a `processed_at` field, and null means the event is queued, which gives her the pending label.

The user events her client can send map onto her buttons. `user.message` carries text. `user.interrupt` stops the agent mid-execution and can be paired with a follow-up message. `user.tool_confirmation` allows or denies a gated tool. Three more complete the set: `user.custom_tool_result` returns the result of a custom tool that her code ran, `user.define_outcome` defines an outcome, and `user.tool_result` applies to self-hosted environments only.